Spend per workstream, the deliverables a team produced, and the points of friction that come up most often: these are the findings Claude assembles after reading a sample of a team's transcripts. A workstream is one of the groups into which Claude organizes the team's work. The result is a smart report, a Claude Enterprise feature that shows what a team gets done with Claude and what it costs.